**Errors that time can cure and errors that need a change**

Failures from the Claude Compliance API fall into two families, depending on whether waiting can help.

Waiting can help the first family. A 429 Too Many Requests is retried once the `retry-after` seconds have passed. Statuses 502, 503, 504 and 529 are generally retried with backoff, unless the `x-should-retry` header is `false`. A 500 sits at the edge of this family, because its retry depends on `x-should-retry`.

The second family needs something altered first. Statuses 400, 401, 403 and 409 are not retried until the cause is fixed. With a 409 Conflict, the thing to alter is the resource: the request conflicts with its current state, and a step such as detaching child resources must precede the retry. A 404 Not Found is usually not retried at all. If its message names a resource, that resource was most likely deleted or never existed and should be removed from the work queue, although some 404s mean something else.

Two 400s announce a special remedy through `error.details.error_code`:

- `transcript_page_read_limit_exceeded`: a page of a session's transcript is too large to read, and the same request must not be resent.
- `api_key_not_restricted_to_organization`: a new key must be created.

The second code concerns linked Claude Console organizations with Enterprise Frontier Safeguards. If a key was created there before the Compliance API turned on for that organization alone, it can cover every organization under the parent, and the API refuses it. A Console Admin API key newly created in that organization is restricted to it and clears the error.